At shift change in a bottling plant, the incoming supervisor takes over a root-cause report that Claude had only partly written. The plant's software builds the continuation under the new supervisor's user profile.

Resumable Messages (beta, header `resumption-2026-10-08`) doesn't allow that swap. A resuming request adds the appended blocks and the resumption token, and it may alter a short list of fields such as `max_tokens` and `stream`. Everything else has to match: the user profile, the beta headers, the complete blocks and every field outside that list. The software should store the original request with the token and continue from that copy, keeping the first supervisor's profile until the turn ends.

A few exceptions exist. The latest `container` ID may differ, and so may the specific changes defined for using Resumable Messages with other features and for refusals and fallback.